Checked exceptions do not appear in the Anthropic Java SDK. They are widely considered a mistake in the Java language, and Kotlin omitted them for that reason. The objections are that they are verbose to handle, encourage error handling at a level of abstraction where nothing can be done about the error, are tedious to propagate, and work poorly with lambdas. The last two problems both stem from the function coloring problem.